The head of data at a subscription business has a worry about letting an assistant answer questions in Slack. "Active customer" means two different things at his company, and some tables have never been checked.

The self-serve data starter instruction in Anthropic's Claude Tag guide for startups (November 13, 2026) covers both cases. Claude Tag is Claude working in a Slack channel, and a starter instruction is a message that tells it what to remember there. This one opens:

```
@Claude remember for this channel: answer from our governed models and the definitions in [data skills repo]. If the data isn’t covered there, say it’s unvalidated instead of guessing. Lead with the answer, then give the number, what’s driving it, and any caveat.
```

A later sentence reads: "If a metric’s definition is unclear, ask which one we mean." He would replace the bracketed placeholder with his team's repository of definitions. The instruction also fixes the order of a reply: answer, number, driver, caveat.